**Which plugin does Claude Code's LSP recommendation pick when marketplaces overlap?**

*I've added a third-party marketplace that has its own Go language server plugin. Will the LSP plugin recommendation dialog suggest that one or Anthropic's?*

The official marketplace's plugin, which for Go is `gopls-lsp`. Whenever several marketplaces offer a code intelligence plugin for the same file extension, Claude Code's **LSP plugin recommendation** dialog puts the official one forward.

For the dialog to appear at all, two things must be true of the file Claude edited. First, a marketplace must list a code intelligence plugin for that extension; it can be one you added or the official marketplace that Claude Code registered for you. Second, that plugin's language server binary must be installed on your machine.